# Real Tables in Pitch Decks: The pitch-deck Skill's Rules

The pitch-deck skill, part of the Pitch Agent plugin in Anthropic's `anthropics/financial-services` GitHub repository, gives Claude instructions for filling investment banking PowerPoint templates with data. One of its critical anti-patterns is the text-based "table": content made to look tabular with pipe characters (`|`), tabs or spaces instead of an actual PowerPoint table object. The skill's position is that such content is not a table at all. Its columns will never align properly, it cannot be formatted consistently, and it looks unprofessional.

The recognition test is simple. Anyone typing `|` characters, or leaning on spaces or tabs to form columns, is producing text. Claude must also check its work: after creating any table, it has to verify that the result is an actual table object, following the verification methods in the skill's `xml-reference.md` file.

Once a real table object exists, the skill's guidelines govern its layout. Text columns are left-aligned in both header and content. Numeric columns are right-aligned or center-aligned, and the header takes the same alignment as the numbers beneath it. The table fills the designated section width completely.

Two kinds of row get special treatment. The header row has bold text in white or another contrasting color, set on a background shaded in the template's brand color. A consensus or total row is also bold, but it is set apart by a separator line above it and by distinct background shading.